Marco is a backend developer who has never called Claude from code. His company uses Google Cloud, and he wants to get set up, send a first message, keep a conversation going over several exchanges and get output his program can parse.

The first section of the Claude Academy course "Claude with Google Cloud's Vertex AI" covers those steps. Named "Accessing Claude with the API", it has these lessons in order: Accessing the API, Vertex AI Setup, Making a request, Multi-turn conversations, System prompts, Temperature, Response streaming, Controlling model output, and Structured data. For his setup question Marco starts with Vertex AI Setup, and for parseable output he goes to Structured data. A quiz on accessing Claude with the API ends the section.